The endpoint `GET /v1/compliance/organizations/{organization_id}/security_posture`, part of the Compliance API, works as a live evaluation and not as an archive. All of the controls are evaluated at the time of each call, and `evaluated_at` in the response gives that time. A call stores no result, so the endpoint holds nothing from earlier calls that a later request could return.